A cautious release manager, Tomasz, wants to check on a colleague's migration but worries that asking for a progress report could change files that someone else is working on.

With the Code Modernization plugin for Claude Code, the `modernize-status` command inspects and never modifies, with one exception. It refreshes the report page at `analysis/$system/REPORT.html`, where `$system` is the name of the system being modernized, by running:

```
python3 "${CLAUDE_PLUGIN_ROOT}/scripts/build_report.py" $system
```

That refresh is only a convenience. If the script fails, or if Tomasz's machine has no `python3`, the command tells Claude to say so in one line and carry on with the rest of the status report.